**Loading a claude.ai plugin change into a running Claude Code session**

When an added or removed plugin syncs from your claude.ai account while an interactive Claude Code session is open, the change can wait until your next start of Claude Code. To load it in the open session instead, run `/reload-plugins` there. Claude Code can prompt you about this with the line `Plugins changed. Run /reload-plugins to activate.` Plugins synced from claude.ai show up in terminal sessions from Claude Code v2.1.273 onward.